The review-contract skill is part of the Legal Productivity Plugin in Anthropic's GitHub repository anthropics/knowledge-work-plugins. It reviews a contract against an organization's negotiation playbook, the record of the positions that organization prefers. Under the skill, Claude analyzes each clause, flags deviations from the playbook, generates redline suggestions (proposed edits to the contract wording) and provides business impact analysis. The skill states that it assists with legal workflows but does not provide legal advice, and that qualified legal professionals should review all analysis before it is relied upon.